**I bought credits on my personal Claude account, some straight from Anthropic and some in the phone app. Do I get that money back when I migrate?**

Only part of it. When a personal Claude account is migrated to a Team or Enterprise organization, credits bought directly from Anthropic are refunded. Credits purchased in the mobile apps are not.

In your case, the direct purchase comes back to you and the in-app purchase doesn't. Where you bought the credits decides the outcome, so it's worth checking that before you click "Move now," since the move can't be reversed.